**Briefing: AI Social Hub by MakeBox**

AI Social Hub by MakeBox is a plugin listed in the Claude marketplace on claude.com, where its page carries an "Add to Claude" link. Its job, as the listing describes it, is to connect an authorized CRM location to Claude. CRM stands for customer relationship management, the kind of system a business uses to keep track of its customers. The listing names five areas that the connection covers: social planning, contacts, conversations, calendars and deals.

Setup runs through MakeBox. A user signs in to MakeBox and then connects their location. The listing adds one condition on cost: "MCP access is a separate subscription." MCP is the Model Context Protocol, the standard through which Claude connects to outside tools and data, so a person who signs in to MakeBox should expect MCP access to be subscribed to separately.

Two components come with the plugin. The first shares the product's name: AI Social Hub, a connector that connects to social.makebox.ai. The second is called social-workflow. Someone who adds AI Social Hub by MakeBox to Claude gets both of these parts, and the social.makebox.ai address is the endpoint that the listing gives for the connector.